Meir Amiel, Salesforce's President and Chief Trust and Infrastructure Officer, said in a December 18, 2026 interview with Anthropic that organizations are still "understandably hesitant" to bring some workloads to frontier AI. He gave three reasons: the data is highly sensitive, the environment is regulated, or the organization's trust requirements are especially high. Amiel saw the opportunity in continuing to raise the trust bar across security, privacy, governance, and customer control, so that more organizations can use these capabilities safely and with confidence.